**Questions and answers on the research behind Juno**

*Who leads Juno, and what background shaped it?*
Marshall Gould is co-founder and CEO of Juno, an AI health assistant for people living with chronic illness. He and his co-founder both have chronic conditions. While earning a master's in genomic medicine at Oxford, he researched how people with chronic illness use social media. Gould says that one in three adults live with a chronic condition, and that many "look fine on the outside, but it's just a mask for trying to live a normal life."

*Did that research reach the product?*
Yes. It showed roughly eight times more engagement with encouragement and small wins than with negative content, and Juno's prompts rely on that finding. Motivational theory informs them too: the prompts lead people toward their own realizations and avoid naming what's wrong.

*Does Juno simply reassure people?*
No. Its tone is deliberately non-judgmental, but the Claude customer case study on Juno notes that a model agreeing with whatever a user says can be highly retentive and quietly harmful. Gould said the aim is something more actionable that makes people healthier, not the nicest chatbot in the world. In Juno's semantic analysis, mood often dips during the first few sessions before climbing over time.

*Where does this guidance live?*
Juno's agents are steered by a system prompt of roughly 4,000 lines, refined over three to four months. The team adopted it after finding that prompting Claude, and moving to each newer release, outperformed the fine-tuned model they first relied on.

*How were patients involved in picking a model?*
A hundred people with chronic illness each posed a real health question in a head-to-head usability test and scored every model's answer for usefulness. Claude Opus, for which the case study gives no version number, came out highest among the models tried.